**I'm a bench biologist with 10x sequencing data and not much bioinformatics experience. Can Claude help me analyze it, and where do I find the integration?**

Yes. The 10x Genomics integration in Claude for Life Sciences makes single cell and spatial analysis a simple, conversational workflow. It serves two kinds of users: biologists like you, who can analyze their own sequencing data, and core labs, which can quickly perform batch processing. As for where to find it, 10x Genomics is available as a Desktop Extension, and you use it in the Claude Desktop App, so download that app first.